Last month a toy manufacturer deleted its safety-label helper, yet the ID still shows up whenever a developer reads what Claude loads for the packaging team in Slack. She wonders whether her script must filter it out before adding anything.

It doesn't have to. With the Claude Tag API, which is in beta and limited to Claude Enterprise organizations, the `plugin_ids` of a Bundle (the object that loads plugins into Claude's Slack sessions) can contain plugins that don't load, and deleted ones are an example. Seeing an ID there isn't proof that the plugin is active.

An update may include such entries again. Her Python SDK script can reuse the fresh list as it is and append the new ID:

```python
client = anthropic.Anthropic()
plugins = client.beta.organization.claude_tag.bundles.plugins

current = plugins.retrieve("capp_011CZkZjLP1cWxj5EtMmdgbq")
plugins.update(
    "capp_011CZkZjLP1cWxj5EtMmdgbq",
    plugin_ids=[*current.plugin_ids, "plugin_01Mr2wP7sU3aJ8vX5cY6nS9t"],
)
```